**Q: I set a connector's "Default state" to "Off" in the Enterprise Admin Console so it would start disabled in Claude for PowerPoint. It's still active. Is that a bug?**

No. The Claude for Microsoft 365 add-in, which covers Excel, PowerPoint, Word, and Outlook, doesn't use an MCP server's "Default state". A server marked "Off" in the console works in the add-in like any other server. Members who don't want it can switch it off themselves in the add-in's "Connectors" menu. If your aim is to keep the server away from members, withhold it: remove it in the console for everyone, or set a server list without it in a group's permission policy. Either method also withholds it from Claude Desktop.